**Cancel a Message Batch may cancel no requests**

The beta Cancel a Message Batch endpoint of the Claude API (`POST /v1/messages/batches/{message_batch_id}/cancel`) initiates cancellation of a batch of requests, but it doesn't promise that any request ends up canceled. If the batch's requests were non-interruptible, the cancellation may result in no canceled requests at all. The batch's `request_counts` object states how many requests were actually canceled, so read it instead of assuming that the call stopped work.